Finding out what network access a new agent needs is an iterative job in the openshell-policy quickstart (anthropics/claude-quickstarts), finished when `agentpolicy promote` finds nothing more to add. Each round runs the agent on real tasks, gets an immediate decision on every rule it requests, and follows with promote and `agentpolicy shrink`. The dispatcher, reviewer and audit collector must all be running, with `profiles.<name>.proposals: true` set. The work belongs in staging, on tasks you picked, away from anything you would not want the agent to touch. This phase is named Discover.